A startup founder, Noor, is deciding how her travel product's interactive itinerary should appear in AI assistants. One engineer favors the community project MCP-UI, another favors OpenAI's Apps SDK, and she does not want to bet on two separate approaches.

MCP Apps was designed for this split. It is an optional, backwards-compatible extension to the Model Context Protocol (MCP) that lets servers deliver interactive interfaces to host applications. SEP-1865, created 2025-11-21, set out to unify the approaches pioneered by MCP-UI and the Apps SDK into a single, open standard, and the architecture of both significantly informed its design.

Noor's team can target MCP Apps: an HTML UI resource under the `ui://` scheme, referenced from tool metadata and negotiated between client and server. Since SEP-1865 is preserved only as the accepted design, implementation should follow the current MCP specification and its changelog.